Gains of 0.5 and 1.0 points, neither distinguishable from run-to-run noise, were all that appeared when Claude Haiku 5.5 and Claude Sonnet 5.5 were given access to a stronger model on the 198-question GPQA Diamond set. In these October 7, 2026 runs at default effort, nothing in the prompt requested consultations, and the two executor models never made one on any question. The capability that sat idle was Claude Platform's advisor tool, configured with Claude Opus 5.5 as the advisor.